# Troubleshooting: an unfamiliar CA appears on the tunnel's page

**Symptom.** An Owner opens a Claude Enterprise MCP tunnel in claude.ai and sees, under **Certificates**, a certificate authority (CA) that the engineering team doesn't recognize.

**Background.** A setup token lets the tunnel stack's setup component register a CA through the tunnel certificate API (beta). Whoever holds the token can add or revoke CAs until it is revoked or expires, so it should be revoked the moment setup passes. A running install has no use for it.

**1. Confirm that the token is really revoked.** The command `kubectl -n mcp-tunnel delete secret tunnel-setup` only removes the cluster's copy and leaves the token valid. Revocation is done by an Owner, under **Setup tokens** on the tunnel's page.

**2. Don't assume that revocation cleaned up.** A CA that the token added stays on the tunnel afterward. The comparison below is done once per token.

**3. Collect fingerprints from all installs.** Print the CA fingerprint for each install of the tunnel, counting stopped installs and those sharing a cluster or host. On Helm, use each install's own name and cluster context; on Docker Compose, use its own deployment directory. An added host uses the CA of its first host.

**4. Compare.** The Owner matches the fingerprints against **Certificates**. A forward proxy's CA isn't expected among them.

**5. Escalate what remains.** For a listed CA that no one can explain, work through the procedure for revoking an unused certificate together with an Owner. It begins by ruling out an old CA that some install still serves. A CA that is still unexplained after that check calls for the compromised MCP tunnel response too, and this holds even when the Owner has already revoked the CA.